**Who reinstalls Claude Tag in one Slack workspace, and where**

When a single Slack workspace needs its Claude app reinstalled, for example after Slack revoked the app's authorization, the job belongs to a Slack workspace admin. That admin doesn't uninstall anything, as doing so would delete the workspace's Claude data. The install ends with approving Slack's consent screen, though Slack sometimes stops short and shows **Unapproved permissions requested** rather than completing it. The starting point for this Claude Tag reinstall is the Claude for Slack page, https://claude.com/claude-for-slack, and its **Add to Slack** option.